**Cleaning up after replacing an uploaded file**

Files stored with the Claude Files API can't be modified after upload, so changing content means uploading a new file and deleting the old one. Since deletion can't be undone, it helps to look at the old file's information first. In the Python SDK, that lookup is `client.files.retrieve_metadata(file_id)`, and the removal from the workspace is `client.files.delete(file_id)`. Below, `old_file_id` holds the ID of the outdated upload.

```python
old_file = client.files.retrieve_metadata(old_file_id)
print(old_file)

client.files.delete(old_file_id)
```